**Doesn't `isError: true` stop the action in an MCP tool hook?**

*My scanner tool returns `isError: true` when it hits a problem. I expected Claude Code to halt, but it carried on. Bug?*

That's the intended behavior. When the tool called by an `mcp_tool` hook returns `isError: true`, Claude Code produces a non-blocking error for the hook and execution continues. An error result isn't treated as a refusal on its own. To have the action blocked in that case, set `onFailure: "block"` on the hook handler:

```json
{
  "type": "mcp_tool",
  "server": "my_server",
  "tool": "security_scan",
  "onFailure": "block"
}
```

Separately, a tool that wants to block deliberately can return a single text content item containing only a hook JSON output object.